**Is something buffering my thinking stream?**

*We moved a chat feature to Claude Sonnet 5.6 with summarized thinking over the streaming Messages API. Nothing visible shows up for a while, and then the reasoning summary appears. I'm about to blame our network layer. Should I?*

A quiet period there is expected model behavior. Claude Sonnet 5.6 and Claude Opus 5.6 send the summary requested by `display: "summarized"` only after the reasoning has ended. You may see `thinking_delta` events (the events that carry thinking text) during the wait, but their `thinking` string is empty. Timing depends on the model: some stream the summary while Claude thinks, and these two hold it until the end. Plan your interface around the pause, and don't read the empty deltas as a fault.